Hold off on storage work until Anthropic says yes. If a customer is going to keep the key and the bucket for their Claude safety data, take them through onboarding as far as Anthropic's approval, and only then set up their bucket and key. The customer has to be eligible whether or not your end users can send open-ended prompts. This ordering belongs to the customer-held path of Enterprise Frontier Safeguards (EFS) for customer traffic, in beta.